A controller preparing a briefing for her chief financial officer wants to cite how a large professional services firm views AI agents in finance departments, with a named person behind the statement.

Anthropic's Cowork announcement of February 24, 2026 quoted Sanjay Subramanian, PwC's Anthropic Alliance Leader. He said: "Three waves have reshaped professional work: productivity tools, cloud and search, and now agentic AI." He went on to say that "PwC is partnering with Anthropic to bring enterprise-grade agents into the office of the CFO." In his account, the aim is to make finance teams a more strategic and valuable function by giving every team member the tools to do more ambitious work, make better decisions, and grow the business. The controller should attribute these views to Subramanian of PwC.